When an edit to your own Claude Code settings file has no effect, your organization may have decided that setting for you. In an organization that manages Claude Code, certain values can't be changed from personal files at all. To learn which managed origin is in force for you, look for the line labeled `Setting sources` in the output of the `/status` command.